**Q: I've practiced employment law for years. My understanding is that the worker-classification skill in Anthropic's claude-for-legal repo has each state's contractor test and thresholds written into it, so I can treat it as a reference. Is that right?**

No. The worker-classification skill in the employment-legal plugin says of itself: "This skill teaches the reasoning pattern. It does not state the law." It supplies a way to work through a proposed engagement and decide whether the facts support employee, independent contractor, temp or vendor status. The legal content has to come from elsewhere. The skill requires that every test formulation, statutory citation, threshold and carve-out come from current research for the applicable jurisdiction. The plugin as a whole also treats every output as a draft for attorney review, not a legal conclusion.